Ahead of a planning meeting, the tech lead at a wind-farm maintenance company lists every dependency of a turbine-log summarizer built on Claude, with a column for release stage and a column for governing agreement. One row is still blank: the arrangement under which Anthropic doesn't retain the tool's prompts and responses and data is written to company-owned storage.

That row is Enterprise Frontier Safeguards (EFS), and its release stage is beta. EFS is available under the customer's agreement with Anthropic, such as the Internal use only terms, the Commercial Terms of Service (https://www.anthropic.com/legal/commercial-terms), and the Service Specific Terms (https://www.anthropic.com/legal/service-specific-terms). The lead enters "beta" in the first column and those agreements in the second. EFS is limited to eligible organizations, and on Claude Platform an Organization Admin accepts its terms in the Claude Console once Anthropic confirms eligibility.